**I poll our Claude user profiles to catch bans, and it feels wasteful. Can Anthropic notify my server instead?**

Yes, through organization webhooks in the Admin API. They were added in beta on October 20, 2026, and use the `webhooks-2026-10-07` beta header. The `/v1/organizations/webhooks` endpoints register webhook endpoints for two event types. One fires when Anthropic restricts or bans one of your organization's user profiles, the records that identify which end customer an API request is for. The other fires when that restriction or ban ends, so you hear about both the start and the finish.

Before you replace the polling job, request access by contacting your Anthropic account team.